The Claude bash tool does not support interactive commands. Its session, a bash process that the developer's application keeps alive to run commands Claude requests, can't run `vim`, `less`, password prompts or anything else that waits for input on stdin. A command that waits for input never completes and blocks the session, so each command should have a deadline after which the application stops the shell and restarts the session.